**I have a memory at `/notes/todo.md` and tried to create another at `/notes`. The paths aren't identical, so why did I get a 409?**

They overlap, and that is enough. The beta Memories API for Claude Managed Agents memory stores returns `BetaManagedAgentsMemoryPathConflictErrorObject`, with type `"memory_path_conflict_error"` and HTTP status 409, when you create or rename a memory and the path you give is either already used by another memory or overlaps another memory's path.

Two paths overlap when one is an ancestor of the other. `/notes` is an ancestor of `/notes/todo.md`, so your request conflicts with the existing memory. The reverse case overlaps as well: creating `/notes/todo.md` while a memory exists at `/notes`.